**Q: When people open a Code session on our remote dev box from Claude Desktop, can it start in the repo folder?**

Yes. Set `startDirectory` on that host's entry in the managed setting `sshConfigs`. Claude Desktop v20.12914.0 (2026-12-31) added the field, which names the folder on the SSH host where new Code sessions start. The path begins with `/` or `~/`, so `/srv/app` and `~/repo` both have the right form, while a bare `repo` doesn't.

Older versions of Claude Desktop ignore `startDirectory`. If a user's sessions don't open in that folder, check whether their app is at v20.12914.0 or later.